A graduate student, Amara, wants to know why a company's tablet sales fell. She downloaded only the financial statement PDFs, and her extracted notes contain plenty of numbers but none of management's reasons.

The Claude Cookbook recipe "Using Haiku as a sub-agent" (Python) runs into the same limit: a sub-agent, here a Claude Haiku 5.5 call that extracts information from a PDF, can report only what the supplied document contains. Apple's Q3 FY2023 PDF held just the condensed consolidated statements of operations, balance sheets and cash flows. It had no Management's Discussion and Analysis (MD&A), where management typically explains what drove changes in sales. In the sample output, Claude Haiku 5.5 said that the full Form 10-Q or the earnings release commentary would be required to identify the specific drivers.

To get explanations, Amara needs to add documents of that kind to the set she supplies.